Tomás has two March subledger exports in a folder and a blank chat bar in Claude Cowork. His first attempt would have been "compare these files", but he needs a workbook and entries that his controller can review.

A fuller prompt spells out the currency treatment, matching method, categories and output. With Cowork pointed at the folder holding both exports, the FX rate sheet and the journal entry template, he can paste this:

```
Reconcile the March intercompany balances across both subledgers. Normalize FX to USD at the month-end rate, fuzzy-match by amount and reference, and sort the differences into timing, rounding, and true breaks. For every true break, draft the journal entry with Dr/Cr, memo, and support reference, and write the recon workbook to this folder.
```

Dr/Cr stands for debits and credits. The prompt works with or without the Finance plugin installed.